Under Workload Identity Federation (WIF), the Claude Platform feature that accepts short-lived identity tokens from a developer's own provider, each provider supplies a different form of identity to the Claude API:

- **SPIFFE or SPIRE:** a JWT-SVID, a signed JSON Web Token whose `sub` claim is the workload's SPIFFE ID.
- **Self-managed Kubernetes cluster:** a projected service account token, native to the cluster.
- **Okta:** a service application identity.

Knowing which provider vouches for a workload therefore tells you which of these it presents.